Hands-on exercises and an in-depth exploration of various prompting techniques are what Anthropic wants learners to have worked through before they continue with its "Real world prompting" course. For learners who have not done so, the company's strong recommendation is to complete an earlier course in the anthropics/courses GitHub repository first. That earlier course is the "Prompt engineering interactive tutorial".